Agnieszka, a product designer in Kraków, thinks fastest when she speaks Polish. She wants to talk through a checkout flow aloud and have Claude lay it out visually, without first translating her thoughts into English.

Dictation in Claude Whiteboards supports this. Claude Whiteboards is a shared board where Claude organizes ideas into diagrams and flows, in beta on Pro, Max, Ultra, Team, and Enterprise plans. Dictation follows the browser's language, so Agnieszka makes sure her browser is set to Polish and then selects the microphone next to the send button.

The supported dictation languages are Amharic, Chinese (Simplified), Czech, Danish, Dutch, English, French, German, Greek, Hebrew, Hindi, Indonesian, Italian, Japanese, Korean, Norwegian, Polish, Portuguese, Russian, Spanish, Swahili, Swedish, Thai, Turkish, and Ukrainian.